For a one-week spike in cost per lead, the ad-manager skill in Anthropic's Small Business plugin models a reply that holds off on any action. The reply measures the week against the account's average, points out how few leads were involved and under what circumstances, and labels the result normal swing. Its illustrative wording begins:

```
Cost per lead was USD 89 this week against a USD 54 average — but that's 6 leads on
a rainy week, which is inside normal swing for this account. Nothing to do
yet.
```

The numbers belong to a sample account.